**Briefing: questions a team might ask before adopting Aikido Security for Claude Code**

*What is it?*
Aikido Security is a security-scanning plugin for Claude Code, found in the Claude plugin marketplace. It is powered by the Aikido MCP server, where MCP is the Model Context Protocol that links Claude to external tools.

*What does it catch?*
It covers code that a user writes or modifies, and it detects three categories: SAST (static application security testing) vulnerabilities, exposed secrets, and misconfigurations in Infrastructure-as-Code, often shortened to IaC.

*When does the checking happen?*
The plugin's marketplace listing says that files are scanned in real time and that Claude is guided to fix issues before they ship.

*What must be in place first?*
The plugin needs Node.js version 18 or later, and it needs an Aikido API key.

*Where does the key come from, and where does it go?*
It comes from app.aikido.dev, under Settings → Integrations → IDE Plugins. After installing the plugin, the user passes it to the setup command, replacing the placeholder with the real key:

```
/aikido:setup your-api-key
```

*Does everyone have to learn a command to request a scan?*
No. The plugin offers the `/aikido:scan` command, but users can also ask Claude in plain language. Two such requests are "scan my code for security vulnerabilities" and "check for exposed secrets in the files I changed."